**Fast mode availability check behind an LLM gateway**

The fast mode availability check is a request that Claude Code sends to `api.anthropic.com`. It travels through any HTTP proxy that is configured, and it never goes to an LLM gateway, even when `ANTHROPIC_BASE_URL` points Claude Code at one. The check isn't sent in every case, but when it is, that is its path. Organizations whose developers use Claude Code fast mode behind such a gateway should keep `api.anthropic.com` reachable through their proxy.